**Twelve reviews in, one review out**

*Using JSON outputs with `claude-haiku-5-5`. Each array item is `rating`, `author`, then `summary`. The array closes after the first entry. Where do I look?*

Look at `summary`. In Claude's JSON outputs, on supported models such as `claude-haiku-5-5`, an array can stop after its first item when the last property of each item is long free text, such as a note or summary.

The fix is in the item schema and has three parts. Make `summary` required. Allow `null` for it if some reviews might give nothing to summarize. Then list a short required property after it, so that the long text is no longer last. Moving `rating` below `summary` and keeping it required would do that.